**How to get a pairing code when Claude Tag says the Slack installation is out of date**

Setting up Claude Tag includes sending `@Claude connect` in Slack to obtain a pairing code (also called a link code), which links the workspace to a Claude organization. Follow these steps when Claude answers like this instead:

> This workspace's Claude app installation is out of date — it hasn't granted the [permission name] permission(s).

The reply means the Claude Slack app was never granted a permission it now needs. Claude can't create a link code until a Slack admin reinstalls the app or approves its updated permissions.

A Slack workspace admin does the following:

1. Click the **reinstalls the Claude app** link in Claude's reply. Opening Claude for Slack (claude.com/claude-for-slack) and clicking **Add to Slack** works as well. Do not uninstall the app beforehand: the reinstall goes over the existing app, and your settings carry over.
2. Approve the consent screen that Slack displays. Each permission being added is listed there.
3. Send `@Claude connect` a second time. A successful reinstall produces a reply with a pairing code in it.
4. Pass the code to the person running Claude Tag setup in the console. It expires after 15 minutes, so hand it over promptly.

**On Slack Enterprise Grid.** The wording and the role differ. The message refers to "this Slack organization's Claude app installation" and asks a Slack organization admin to reinstall the org-wide app. That reinstall starts from inside one of the Grid's workspaces, using **Install to entire organization**.